The `HTTPS_PROXY` address of a Claude Enterprise MCP tunnel installed with Helm must contain no credentials, because both the pod spec and the Helm history store it. If the forward proxy requires credentials, the preferred solution is a rule that lets the tunnel stack through without them. A credential-free `extraEnv` entry in `values.yaml` looks like this:

```yaml
- {name: HTTPS_PROXY, value: "http://proxy.example.corp:3128"}
```